**Telling computer tool calls apart**

Code that reads computer toolset calls from the Claude beta Messages API can identify the action from `name`, which holds values such as `"right_click"`, `"screenshot"` or `"scroll"`. Only `name` and the type of `input` are specific to the action. Every block carries `type: "tool_use"` (the default) and `toolset_name: "computer"`, may carry a `caller`, and has an `id` string made of letters, digits, underscores and hyphens:

```
pattern: ^[a-zA-Z0-9_-]+$
```

Types built on this shared structure include `BetaComputerScreenshotToolUseBlock`, `BetaComputerScrollToolUseBlock` and `BetaComputerRightClickToolUseBlock`.